**Q: Anthropic's sales rollout plan for Claude is two steps, right? Run a pilot, then scale it up?**

It has three phases, not two. The plan in Anthropic's guide "Building an AI-native revenue organization," published September 15, 2026, runs set up, pilot, scale. The missing step is the first one. Before the pilot, the guide says to make setup decisions about owners, connectors, IT and security, success metrics, and spend visibility. The rollout plan also comes with the use cases that revenue teams run most, and those use cases are mapped by role. The guide is written for revenue leaders rolling out Claude across a sales organization.